Spelling out a value that a Claude model would have used anyway does not disturb the Claude API prompt cache, so code that starts sending `effort` at the model's default behaves as if the field were omitted. Actually changing the level at the top of the request is a cache-breaker. A cache-preserving alternative exists, though it fails with a 400 unless both the model and the `thinking` setting in the request support it: a per-message effort change.